# Narrated session: applying a `config/` edit on one Docker Compose host

An operator runs a Claude Enterprise MCP tunnel on a single Docker Compose host. Two containers matter for this change: `mcp-proxy` (the proxy) and `tunnel-client` (the tunnel client). She has saved her edit in `config/` and is in the install's deployment directory.

Her first instinct is to restart the proxy and nothing else. She doesn't, since a proxy-only restart can cut calls that are still open. She stops the tunnel client and recreates the pair in one chain:

```bash
docker compose stop tunnel-client &&
  docker compose up -d --force-recreate mcp-proxy tunnel-client &&
  sleep 5 && docker compose logs mcp-proxy
```

While it stops, the tunnel client turns away new requests and allows open calls as long as 60 seconds to finish. She has warned colleagues that the host accepts nothing new until those calls are over and the replacement client has connected. A separate no-gap procedure exists, but she chose not to use it today.

The proxy log prints, and `mcp-proxy listening` is not in it. She takes the host out of service before investigating:

```bash
docker compose stop tunnel-client
```

After fixing the error, she repeats the entire chain from the top. This time the line appears.

One log remains:

```bash
docker compose logs tunnel-client
```

She looks for two things. `relay authenticated` must be there, and no line may say `at capacity`. Both hold. Because this edit was a standalone change and not a step inside another procedure, she finishes by testing the tunnel with a tool call.